**I've integrated a few MCP servers before. My understanding is that the Zoho Projects connector for Claude exposes only four tools, all prefixed ZohoMCP_. Is that correct?**

That's correct. The Zoho Projects MCP connector's page in Anthropic's Claude marketplace lists exactly four tools, and each name begins with `ZohoMCP_`:

```
ZohoMCP_executeTool
ZohoMCP_getFeatures
ZohoMCP_getSchema
ZohoMCP_listTools
```

None of the four names mentions a particular record type such as a task or a milestone. The listing nonetheless describes the connector as covering projects, tasks, milestones and timesheets: it can retrieve project data and track progress, and with the required permissions it can create, update, assign and manage projects, tasks, milestones and time entries.